**Q: My invitations all had the same subject line, but people answered however they liked. Some just wrote "sounds great," and others replied on old threads. Won't Claude miss those, since email search only matches keywords?**

Claude's search of a connected Gmail inbox isn't limited to exact keyword matches. It understands context, so it can find related emails even when the subject line differs from your original invitation or the reply landed in an unrelated older thread. The condition is that Claude needs clear direction about what you're looking for. Tell it what you sent, about when, and to roughly how many people, and mention that replies came back under different subjects. Then state what counts as a match, such as speaker confirmations for your March conference.